**Q: I made a bundle in Claude Tag. How do I get a GitHub repo into it? The dialog just says "Connect a GitHub account to your organization first."**

That message appears when no GitHub account is linked to your Claude organization yet. Linking happens under **Organization settings > Git providers**, and the person doing it must be both an owner of the GitHub organization and an Owner in your Claude organization.

Once an account is linked, open the bundle and do the following:

1. Under **What's in it**, click **Add** and choose **Repository**.
2. Pick the **GitHub account** if more than one is linked.
3. Search for the repository and select it.
4. Click **Add**.

The bundle's places then decide which channels can use that repository.